**Three members implemented, seventeen available**

The computer use toolset on the Claude API, `computer_toolset_20260801`, enables all 17 members by default, so a Python prototype covering only `screenshot`, `left_click` and `type` can receive a call such as `scroll` that it doesn't handle. A `match` statement routes the covered names to your handlers, and everything else raises an exception:

```python
match name:
    case "screenshot":
        return capture_screenshot()
    case "left_click":
        return click(tool_input.get("coordinate"))
    case "type":
        return type_text(tool_input["text"])
raise ValueError(f"Unknown or unimplemented member: {name}")
```

These lines form the body of the dispatcher `handle_computer_action(name, tool_input)`.